**Q: I started some work on claude.ai and would like to pick it up in VS Code with Claude Code. Also, my session list is long and hard to search. Any help on either?**

Claude Code 2.1.33 addressed both in VS Code. It added support for remote sessions, which allow OAuth users to browse and resume sessions from claude.ai. Note the condition: the feature was announced for OAuth users. For finding sessions, the same release added the git branch and the message count to the VS Code session picker, along with support for searching by branch name.